**How does the thinking `display` value change what I see in a streamed Claude API response?**

It decides whether the `thinking_delta` events contain text. With `display: "summarized"`, those events carry a summary of the thinking in their `thinking` field:

```json
{
  "type": "content_block_delta",
  "index": 0,
  "delta": {
    "type": "thinking_delta",
    "thinking": "Let me solve this step by step..."
  }
}
```

With `display: "omitted"`, the events don't disappear. Each `thinking` block still streams one or more `thinking_delta` events, and all of them have an empty `thinking` string. One timing caveat applies to Claude Opus 5.6 and Claude Sonnet 5.6: a block's summary, if it gets one, arrives only after its thinking ends. Under either value, the block finishes with a `signature_delta`.